If an application reassigns `ref_1`, `ref_2` and so on every time the same page is read, the labels Claude kept from an earlier read stop being valid with no warning. Numbers already issued for a tab should therefore stay fixed until the tab navigates. Each label belongs to one tab only, and two events end its validity: navigation of that tab or a material change to its DOM. These rules define the scope and lifetime of element references in the Claude API's browser use tool, `browser_toolset_20260801`.